**Methods and events in the Zoom Cobrowse SDK compared**

The Zoom Cobrowse SDK, as the partner-built Zoom plugin in Anthropic's knowledge-work-plugins repository describes it in its API reference, gives an application two ways to deal with a session. Methods are calls that the application makes on the SDK instance, named `cobrowse` here. Events are notifications that the application subscribes to by passing an event name and a callback to `cobrowse.on`.

| | Methods | Events |
|---|---|---|
| Number documented | Four | Five |
| Names | `startSession()`, `endSession()`, `pause()`, `resume()` | `sessionStarted`, `agentJoined`, `agentLeft`, `sessionEnded`, `error` |
| Usage | Called on `cobrowse` | `cobrowse.on('<eventName>', callback)` |

Among the methods, the use of `await` differs. The two that open and close a session are awaited: `startSession()` yields `{ pin: string, sessionId: string }`, and `endSession()` ends the current session. The two that control screen sharing, `pause()` and `resume()`, appear as plain calls with no `await`.

The end of a session shows both sides together. `endSession()` is the action, while `sessionEnded` is the event that reports a terminated session:

```javascript
cobrowse.on('sessionEnded', () => {
  // Session terminated
});

await cobrowse.endSession();
```

`sessionEnded` is the only one of the five events whose callback is shown without an argument. The other four receive a session, agent or error object.

Pausing should not be confused with ending. `cobrowse.pause()` acts on screen sharing and has `cobrowse.resume()` as its counterpart, whereas `endSession()` acts on the session itself. No event for pausing or resuming is among the five listed.